Agent config and environment config: these two inputs are what Claude Managed Agents requires from a developer. The first covers the agent itself, namely its tools, skills, model and system prompt, and is reusable and versioned. The second covers the sandbox and can be reused across agents. Anthropic handles the agent loop of this hosted product, and every run that results from the two configurations is called a session.